Danielle runs operations at a logistics firm, and a new software supplier has sent her a stack of security and contract documents. Her director wants a yes or a no, plus a list of what the supplier has to fix. Until now she has skimmed the files and written loose notes.

Vendor risk review is a use case for Claude Cowork that is aimed at operations teams and estimated at about 10 minutes. Claude scores the vendor's documents against the company's own risk framework and produces a go/no-go recommendation with the required mitigations. Danielle puts the vendor's SOC 2 report, security questionnaire responses, DPA and MSA in one folder along with her framework. She gives Claude access to that folder in the Claude desktop app and asks for a scored review memo. Claude writes the memo and the mitigation list back to the same folder.